Waiting for a 404 is the wrong recovery when Claude's output on a message thread fails its schema. Take an extraction agent that uses strict tools in its own loop over message threads (Messages API beta, header `message-threads-2026-08-12`, with the conversation kept on the server). After the failure, the API might not have stored that response. The loop should keep it out of its local conversation history and send a new create request without it. Note that the SDK thread helper can keep the response. The failure appears as an `error` event on a stream or as `stop_reason: "schema_enforcement_failed"`.